**Someone told me Claude Code's vim mode can now jump between matching brackets with `%`. Is that so, and what else handy came with that update?**

Yes. Claude Code 2.1.301 added the `%` motion to vim mode: it jumps to the matching bracket and works alone or with d/c/y.

Two other additions came in 2.1.301. In VS Code, Claude's responses render LaTeX math, including `$$` and multi-line `\[ … \]` blocks as well as inline `$…$` and `\(…\)` math. The `claude-api` skill also gained OpenTelemetry tracing guidance, which includes setting up trace destinations with the `ant` CLI.